Someone took Elena's phone from a café table, and that phone was approved to steer the Claude Code sessions running on her work laptop. She can still sign in to Claude from the laptop.

For a lost or stolen device enrolled in Trusted Devices, the setting that requires a verified device for Claude Code Remote Control, Elena handles it herself in three steps:

1. Open account settings at claude.ai/settings/account and select **Log out of all devices**.
2. Sign in again.
3. Check the **Trusted devices** section and remove the stolen phone if it is still listed.

Removing a device revokes its credential immediately. These steps depend on Elena being able to sign in. A member who can't sign in needs an admin to use **Sign out everywhere** in the admin console.